**Q: Does the record that Claude Desktop keeps from our bootstrap server include the inference credentials and MCP servers?**

No. Each device keeps a small record of the last response it applied from the bootstrap server, your organization's endpoint for per-user configuration. That record holds no credentials, no MCP servers, and no other lists such as the folders the app may use. It also doesn't hold whether the Claude and Code tabs are available.

Inference provider settings are left out too, apart from two marks. One says that your server named a different inference connection from the device's own, and the other says that your server named the Claude API as the inference provider. The full response stays in memory, although files that the app writes for crash reporting can hold values from it.